The `anthropic` requirement and any `httpx-aiohttp` entry (also spelled `httpx_aiohttp`) are the dependency pins that the `anthropic` Python SDK upgrade from 0.x to 1.x affects. A pin is a version requirement in a manifest such as `pyproject.toml` or `requirements*.txt`, or in a lockfile such as `uv.lock` or `poetry.lock`. The `anthropic` entry is rewritten for 1.x, for example as a range:

```
anthropic>=1,<2
```

An `httpx-aiohttp` entry is removed when it exists only to make `DefaultAioHttpClient()` work, since 1.x ships the aiohttp transport inside the SDK.